A gcloud access token authenticates the request when a Skill is deleted through Google Cloud. The token is generated inline and sent as a bearer token. The project, the `global` location and the workspace ID are all URL segments, placed ahead of `/invoke/v1/skills/` and the Skill's ID:

```bash
curl https://claude.googleapis.com/v1/projects/$ANTHROPIC_GOOGLE_CLOUD_PROJECT/locations/global/workspaces/$ANTHROPIC_GOOGLE_CLOUD_WORKSPACE_ID/invoke/v1/skills/$SKILL_ID \
    -X DELETE \
    -H 'anthropic-version: 2026-10-21' \
    -H "Authorization: Bearer $(gcloud auth application-default print-access-token)"
```

That command is the Claude API's Delete Skill operation on Google Cloud (Anthropic managed).